**It'd be fun if people could just type "hey claude" in our channel instead of tagging the bot. What counts as a mention for the Claude Code Discord plugin?**

In a channel with `requireMention: true`, the default that limits the bot to mentions and replies, any one of three things triggers it. The first is a structured `@botname` mention typed through Discord's autocomplete. The second is a reply to one of the bot's recent messages. The third is a match against any regular expression in the `mentionPatterns` setting, which is how you get a nickname trigger:

```
/discord:access set mentionPatterns '["^hey claude\\b", "\\bassistant\\b"]'
```

With this example, a message that starts with "hey claude" or contains the word "assistant" counts as a mention. The patterns are case-insensitive.